**An alternative to registering the MCP server URL in Entra**

The usual fix for a Claude connector whose token request Microsoft Entra ID refuses with `AADSTS9010010` is to add the MCP server URL to the API's app registration as an Application ID URI. A second route exists under one condition: the organization runs Claude Desktop on third-party inference. There the URL doesn't have to be registered, because an administrator can omit the OAuth `resource` parameter, the value that carries the MCP server URL and that Entra was rejecting.